**With `limit=20` on the Python plugin list call, I only get 20 plugins back, right? We have far more than that.**

No. In the Python SDK, `limit` sets the page size, and looping over the result fetches further pages automatically. This Plugins API call lists the plugins in your Claude Enterprise organization's own marketplaces, newest first:

```python
client = anthropic.Anthropic()

plugins = client.organization.plugins.list(owner_type="organization", limit=20)

# Automatically fetches more pages as needed.
for plugin in plugins:
    print(f"{plugin.id}: {plugin.name}")
```

Put an Enterprise Admin API key in the `ANTHROPIC_API_KEY` environment variable; the `read:plugins` scope covers this call. The Plugins API serves Claude Enterprise organizations only. It is unavailable to Claude Platform (Claude Console) organizations and to organizations with HIPAA readiness enabled.